**`createStreaming` in the Anthropic Java SDK**

`client.messages().createStreaming(params)` is the streaming method for messages in the Anthropic Java SDK for the Claude API. Rather than returning one finished response, it yields a stream of response "chunks", each typed as `RawMessageStreamEvent`. Your code can process every chunk individually the moment it arrives. In this example, `client` is an `AnthropicClient`, and `IO.println` is the JDK 25 form of `System.out.println`.

```java
MessageCreateParams params = MessageCreateParams.builder()
    .maxTokens(1024L)
    .addUserMessage("Hello, Claude")
    .model(Model.CLAUDE_OPUS_5_6)
    .build();

try (StreamResponse<RawMessageStreamEvent> streamResponse = client.messages().createStreaming(params)) {
    streamResponse.stream().forEach(chunk -> IO.println(chunk));
}
```